**Our Bedrock agent uses `computer_20251124` with Claude Sonnet 5.5. Does it carry over to Claude Opus 5.6 unchanged?**

It doesn't. On Amazon Bedrock, code that migrates from Claude Sonnet 5.5 or Claude Opus 5.5 has to replace the `computer_20251124` tool with the computer use toolset.

For other starting models the step is broader. Coming from Claude Opus 5, 4.8, 4.7, 4.6, 4.5, 4.1, or Claude Sonnet 5, move computer use to the toolset and update your agent loop as well.

Since this changes the `tools` in your Messages API requests, apply it in new conversations. In a running one, you might need to drop the failing blocks.